Text chunking, embeddings, hybrid search using BM25 and multi-index architectures are the subjects an engineer studies on Claude Academy when learning to implement a production retrieval-augmented generation (RAG) system with Claude. These four topics sit together in the course "Building with the Claude API", which teaches building RAG pipelines, under the heading "RAG and Agentic Search".